**Type comments changed after an update, but no breaking change was flagged**

A developer comparing two releases of Anthropic's PHP library may notice that type annotations in doc comments have been refined without the release being marked as breaking. That is consistent with policy. Those annotations are PHPDoc type definitions, and because they play no part at runtime, better versions of them are classed as non-breaking. The package, `anthropic-ai/sdk` (the Anthropic PHP SDK for the Claude API), follows SemVer conventions for its version numbers.